**Q: I'm eager to start using AI on my project. Should I just paste in my work and figure things out as I go?**

The Claude Academy course AI Fluency for Scientists (beta) advises doing some planning first. Before you give an AI your work, develop a plan for how you will collaborate with it, and decide what data you feel comfortable sharing with it. The course's opening part, "Lay the groundwork," is devoted to this step. By its end you should understand different approaches for collaborating with AI and have your own rules for what you want to share. Giving the AI context about your research and goals comes after that in the course.